When a request to TikTok or an action in Zapier fails partway through an ad review, the work is meant to continue on exported CSV data, with the owner told that the connected path is unavailable. Repeated retries and stalling are both ruled out. An ad platform lacking a native connector is never called directly either; a built Zapier connection or a CSV file carries its data. These instructions to Claude come from the ad-manager skill of Anthropic's Small Business plugin.